**Which version and beta values go with a Claude Tag credential update**

When you edit a Claude Tag Bundle's stored secret over the Claude API, the example request carries the date 2026-10-21 in two headers. The version value is the bare date, `2026-10-21`, and it goes in `anthropic-version`. The beta value is `experimental-claude-tag-2026-10-21`, and it goes in `anthropic-beta`.

```
anthropic-beta: experimental-claude-tag-2026-10-21
anthropic-version: 2026-10-21
```

These are the values shown for the beta endpoint Update Bundle Credential, a `POST` to `/v1/organizations/claude_tag/bundles/{bundle_id}/credentials/{credential_id}`.